A list of records can be the top-level value of a tool's structured result in the Model Context Protocol (MCP), specification version 2026-07-28. The result below comes from a tool named `list_users` and holds two user objects directly in `structuredContent`. A tool describes such output by giving its `outputSchema` the settings `"type": "array"` and `items`, where `items` defines each element.

```json
{
  "resultType": "complete",
  "content": [
    { "type": "text", "text": "Found 2 users: Alice (alice@example.com) and Bob (bob@example.com)." }
  ],
  "structuredContent": [
    { "id": "1", "name": "Alice", "email": "alice@example.com" },
    { "id": "2", "name": "Bob", "email": "bob@example.com" }
  ]
}
```